**Q: I'm assuming the Sketch MCP server is some hosted service that I have to set up separately from the app. Is that right?**

No. The Sketch MCP server, the piece that Claude connects to when working with Sketch designs, is built in to the Sketch Mac app. It runs locally on your own device rather than as a hosted service, and it works with any open document. The Sketch listing on the Claude marketplace puts it this way: "The Sketch MCP server is built in to the Sketch Mac app and runs locally on your device with any open document." The setup steps reflect that design. Sketch has to be running, you open a document, and then you start the server from within the app through its command bar.